A computer science student updates Claude Code on a small laptop and goes to change how it looks and how it writes. Out of habit she presses a number key to choose an option, and nothing gets selected.

This is intended in Claude Code 2.1.286, which reworked two pickers. Number keys no longer pick a style in the output style picker, and they no longer pick a theme in the theme picker.

The other changes help on her small screen. The theme picker is now a scrolling list that fits the terminal instead of pushing the preview off screen. The output style picker now opens on the current style instead of Default, so she sees at once which style is active. Each style's description appears on the line under its name.